Filling in the issuer identifier or leaving it blank is a choice to make carefully before connecting an authorization server to Claude Tag's federated agent access, because the result is fixed after connection. A blank issuer means the token endpoint URL is used verbatim. A filled-in issuer, which has to be HTTPS, share the token endpoint's host, and meet the same address rules, is used just as entered. Whichever value applies becomes the token audience.